**Q: My agent kicks off a slow build job as a tool call. While it runs, Claude has nothing useful left to do. Is there a built-in way for it to say "I'm idle until that finishes"?**

Yes. The beta Messages API (`POST /v1/messages`) offers a wait tool for this case. Its schema is `BetaWaitTool20261101`, and it is the tool the model calls when it has run out of work and needs a still-running tool call to produce its result. You declare it in `tools` like this:

```json
{"type": "wait_20261101", "name": "wait"}
```

The `name` value, `wait`, is what shows up in the model's `tool_use` blocks. Be aware that the API never pauses on your behalf after that call; your own code decides when to send the next request.